A distractor row, meaning a row for a wrong answer choice, in the teacher guide of Anthropic's `k12-check-for-understanding` skill (`anthropics/k12-teacher-skills`) first states observably what the student did and then classifies it. A prerequisite gap names prior-grade content not yet secure and routes to the specific prior standard code and sub-skill to revisit. An on-grade confusion names which part of the demand is at issue and routes to a sub-skill or representation distinct from every other row.

```html
<td>[What the student did, observably] — prerequisite gap: [prior-grade content not yet secure]</td>
<td>[The specific prior standard code and the sub-skill to revisit]</td>
```